**Is this event an agent message? Four SDK answers**

Telling whether a beta Claude Managed Agents event came as an agent message once meant comparing with an enum that had exactly one member. After the upgrade to API version `2026-10-21`, the literal value takes its place, in a form that suits each SDK:

| SDK | Check |
| --- | --- |
| Java v3 | `message._type().equals(JsonValue.from("agent.message"))` |
| Ruby v2 | `event.type == :"agent.message"` |
| PHP | `$event->type === 'agent.message'` |
| Go v2 | `case "agent.message":` inside `switch event.Type` |

Go and PHP use a string, Ruby uses a symbol, and Java wraps the string with `JsonValue.from`.